**A handshake that won't complete**

After restoring files from a backup, Arjun, the only administrator at a small engineering consultancy, finds that Claude's encrypted connection to his internal tools fails at the TLS handshake.

The connection is MCP Tunnels (private beta). It carries an inner TLS layer from Anthropic's backend to the MCP Gateway, a component that Arjun runs in his own network. A failed handshake has four things to check:

- The server certificate hasn't expired. It is valid for 90 days.
- The certificate's subject alternative name (SAN) matches `*.<tunnel-domain>`, for example `*.abcd1234.tunnel.anthropic.com`.
- The certificate authority (CA) certificate is registered with Anthropic via the API.
- For Docker Compose, the certificate files are readable by UID 65532, the non-root user that the containers run as.

If expiry is the cause, the Compose renewal command is:

```shell
docker compose run --rm setup renew-cert --output=dir:/data
```